A null return value is how the Windows Video SDK example in the Zoom plugin (from Anthropic's `knowledge-work-plugins` repository) detects a failed join request:

```cpp
IZoomVideoSDKSession* session = g_sdk->joinSession(context);
if (!session) {
    std::cerr << "joinSession returned null" << std::endl;
    return false;
}
```

`g_sdk` is the SDK pointer. The `context` argument states which session to enter and as whom, through the fields `sessionName`, `userName` and `sessionPassword`, while the JWT goes in `token`. Its type is `ZoomVideoSDKSessionContext`.